Turning a quarter's goals and feedback into a written review summary is a task that one Claude marketplace listing shows as a sample use. The suggested wording is "Draft a performance review summary based on this quarter's goals and feedback." That prompt illustrates performance review work, one of four uses given with examples alongside compensation analysis, onboarding and policy guidance, and it belongs to the plugin called Human Resources.